Which number goes in the report to a sailing club's committee? Their forecast-summary bot uses Claude, and the latest eval run left a manifest whose overall score field is dramatically higher than the baseline's. Copying that field would take seconds.

In the `/claude-api hillclimb` workflow, where an app is improved round by round on a fixed eval, an aggregate field in a manifest is not trusted. The reported number is recomputed from the per-instance values in `results.jsonl`, the raw per-case results. The reason is aggregation mixups such as mean versus sum. If ten cases each score 0.6, the mean is 0.6 and the sum is 6.0, so a sum placed beside an earlier mean shows a huge gain although nothing improved. Such phantom results look exactly like a breakthrough until someone checks by hand. The developer therefore takes the per-case values, aggregates them personally, and reports that figure.